Before switching a desktop agent's model to Claude Opus 5.6 or Claude Sonnet 5.6, check its `tools` list. Any earlier computer use tool left there causes a 400, whether the request goes to Amazon Bedrock or to another platform. Replace the old entry with the form that both models use for desktop control:

```json
"tools": [{"type": "computer_toolset_20260801"}]
```

That entry declares the computer toolset, which is GA and needs no beta header.